Picture an agent in Claude Managed Agents with a long system prompt, and a developer who wants one session on `claude-opus-5-6` with the same tools but no prompt at all. Two per-session changes cover it: the model is replaced, and the prompt is set to `null`, which the Python SDK expresses as `None`. Both go to `client.beta.sessions.create()` along with `environment_id`, in an object whose type is `agent_with_overrides`:

```python
agent_ref = {
    "type": "agent_with_overrides",
    "id": agent.id,
    "model": "claude-opus-5-6",
    "system": None,
}
session = client.beta.sessions.create(agent=agent_ref, environment_id=environment_id)
```